A tutoring service built on the Claude API opens every request with the same long instructions, yet each call seems to cost full price. To help with debugging, a developer had added the current time and a request ID to the top of those instructions.

A cost profile estimated from code examines this part of the request, called the prefix: the system prompt and the tool schemas that precede the conversation. Two checks apply. The first is size: how large the system prompt is, and how large the tool schemas are. The second is whether anything dynamic, such as a timestamp or request ID, is interpolated into either.

The developer opens the request-building code, records both sizes and lists the two interpolated values as findings. A usage report would show token totals, but the code is where the injected timestamp is visible.